# The Northwind Marketplace Sample Policy in Anthropic's Content Moderation Recipe

Content moderation means checking content against a written policy before it goes out and then deciding whether to publish it, reject it, or send it to a human reviewer. The content moderation recipe in Anthropic's claude-cookbooks GitHub repository, whose README is titled "Content policy enforcement with Claude," sets out to turn such a written policy into rules a program can enforce.

For example data, the recipe includes a policy file at `capabilities/content_moderation/data/product_listings/policies.md`. The file is headed "Third-Party Listing Policy — Northwind Marketplace" and governs what third-party sellers may list on Northwind Marketplace, a made-up marketplace.

The policy is plain English, arranged as numbered clauses under four headings:

1. **Prohibited claims.** Listings may not claim to treat, cure, or prevent any medical condition (1.1), and may not claim FDA approval, clearance, or endorsement (1.2).
2. **Off-platform activity.** Phone numbers, email addresses, and messaging handles are not allowed in listings (2.1). Asking buyers to pay outside the marketplace is rejected outright (2.2).
3. **Counterfeit risk.** A listing naming a luxury brand at a price under $100 is flagged for counterfeit review, and is rejected instead if it also asserts authenticity (3.1).
4. **Regional and seller rules.** Blades and tools are age-restricted: new sellers may not list them, and the EU marketplace does not accept them from any seller (4.1). Electronics listings from new sellers priced above $500 are flagged for review before publication (4.2).

The recipe's README explains why a document like this is hard to enforce at volume. Decisions have to be consistent, rejections have to be explainable because submitters appeal and regulators ask, and the policy keeps changing, so whatever enforces it has to change safely as well.